After working out a plan in a Claude Code session, you might ask for it to be written up so colleagues can read it:

```text
write this plan up as a doc for the team
```

The reply contains a link to a drafted document, not to an ordinary artifact page on claude.ai. Specs and proposals intended for other readers are routed the same way. The destination is Claude Docs, and this routing applies only when its claude.ai connector is connected to Claude Code.